An engineer at a freight-rail scheduling company is writing a helper script that loads credentials into Kubernetes so claude.ai can reach an internal timetable server. The first draft puts everything in one object with names such as `cert` and `key`.

A Claude Enterprise MCP tunnel uses a separate Kubernetes Secret for each certificate option, each with its own key names. The script creates the Secret for the chosen option in the install's namespace, which is `mcp-tunnel` unless the install has another name.

| Option | Secret | Keys |
| --- | --- | --- |
| Setup token | `tunnel-setup` | `setup-token` |
| Your own CA | `tunnel-ca` | `ca.crt`, `ca.key` |
| Your own server certificate | `tunnel-tls` | `tls.crt`, `tls.key` |

CA stands for certificate authority. For the last option, the command runs from the directory that holds both files:

```bash
kubectl -n mcp-tunnel create secret generic tunnel-tls \
  --from-file=tls.crt --from-file=tls.key
```